How little does a first request need? Emeka is adding care tips to an aquarium-supply shop's site and doesn't want to study a long list of settings before seeing a reply. Every Anthropic SDK example in the Claude API quickstart passes just three things to the Messages API: a model, a max-tokens value of 1000, and a messages list holding one user message. In Python:

```python
import anthropic

client = anthropic.Anthropic()

message = client.messages.create(
    model="claude-opus-5-6",
    max_tokens=1000,
    messages=[
        {"role": "user", "content": "How often should a betta tank be cleaned?"}
    ],
)
```

The token field's spelling depends on the language. Python and TypeScript call it `max_tokens`, while C# and Go call it `MaxTokens`. If Emeka later rewrites the feature in Go or C#, the same three pieces carry over under those SDKs' capitalized names: `Model`, `MaxTokens` and `Messages`.